Time well-spent is the ultimate measure of good problem choice, sitting among 2-year signs such as published results or strong progress, avoided dead ends, multiple high-quality options at decision points, planned skill development and a career matching one's goals. Six-month signs include faster major decisions, productive handling of adversity, no existential crises, regular Level 2 (strategic) evaluation and staying on track or pivoting smartly. Right away, one expects clearer vision, honest risk assessment, contingency plans, compelling materials, project-values alignment and confidence. Skill 9, the Meta-Framework of the scientific-problem-selection skill in Anthropic's bio-research plugin (knowledge-work-plugins repository), sets these metrics.